**Asked by a newcomer:** I got `workflow_run.status_ended` with `result: {"type": "completed"}`. Safe to close everything and show the user their answer?

**Answer:** Not yet. In Claude Managed Agents (beta), that event closes one workflow run, meaning one execution of a program that the agent wrote to direct other agents. It doesn't close the session's work. The agent still reads the run's result, and at that point it can start a new run, which shows up as another `workflow_run.created`.

Check again for open runs before you conclude anything. Keep reading the event stream until every run that you saw created has ended and a later `session.status_idle` arrives with `stop_reason` `end_turn`, not caused by your own request such as an interrupt.